The Claude Platform docs MCP server, which serves current Claude Platform documentation, is identified by its server name. A tool counts as this server's only when the name of the server providing it contains `claude-platform`. The tool name alone proves nothing: a `search_docs` tool offered by any other MCP server is a different tool and does not belong to the Claude Platform docs server.